**Two numbers an owner should hear before a Zapier build**

So that a business owner knows the cost beforehand, two figures belong in the conversation: roughly how many Zapier tasks per day their volume will generate, and which Zapier price tier that lands in. A sample message puts these at about 40 tasks a day and the USD 30 tier. That sample is the good example in the build-connector skill of Anthropic's Small Business plugin, which marks the opposite habit, setting up the connection in silence about cost, as the mistake.